**A 400 during a wind-down**

After her consultancy merged with another firm, Hana wrote a loop that takes every person out of the old Anthropic organization. One of the calls came back with HTTP status 400, and she assumed she had mistyped the URL.

A 400 from the Claude API's Remove User endpoint (`DELETE /v1/organizations/users/{user_id}`, a beta organization endpoint) can have a more specific cause. The endpoint defines the error code `cannot_remove_last_member`, which is returned with status 400. Hana can check for it by reading `error.details.error_code` in the response body, where the endpoint's specific codes appear. Because general HTTP errors are also possible, her Python loop compares the code rather than the status alone:

```python
details = body.get("error", {}).get("details") or {}
if status == 400 and details.get("error_code") == "cannot_remove_last_member":
    print("Not removed: cannot_remove_last_member")
```